`ant beta:sessions connect` attaches your terminal to a Claude Managed Agents session. The command was added in version 1.32.0 of the `ant` CLI.

```
ant beta:sessions connect
```

Once attached, you can follow the session live, send messages, and allow or deny tool calls that are waiting for approval. Passing `--web` serves the Claude Console's session viewer locally and opens the session there instead of in the terminal.